# Questions and Answers: Troubleshooting and Setup in Early Claude Code

These answers describe Claude Code, Anthropic's agentic coding tool for the terminal, as it stood in releases 0.2.30 through 0.2.41.

**How could a user learn more about an MCP server error?**
By running Claude Code in MCP debug mode. The `--mcp-debug` flag, added in 0.2.31, produced more information about MCP server errors.

**Could the startup timeout for an MCP server be changed?**
Yes, from 0.2.41, through an environment variable named `MCP_TIMEOUT`.

**Did the app have to wait for MCP servers before it started?**
Not after 0.2.41. From that release, MCP server startup no longer blocked the app from starting up.

**What addressed terminal compatibility?**
Version 0.2.30 added an ANSI color theme for better terminal compatibility.

**Where were API keys stored?**
On a Mac, 0.2.30 began storing them in the macOS Keychain. The changelog marks this change as Mac-only.

**How could a user see what had changed in Claude Code?**
With the `/release-notes` command, introduced in 0.2.37, which showed release notes at any time.

**Did `claude config add/remove` take more than one value?**
From 0.2.37 these commands accepted multiple values, with either commas or spaces as separators. Version 1.0.7 later deprecated the `claude config` commands in favor of editing `settings.json`.